**Why a long conversation fills up early**

Interview-practice sessions in a career-coaching product run for dozens of turns. The developer adds up the visible questions and answers to guess how much room remains, and her guess is too generous.

Her tally leaves out thinking, the reasoning Claude does before answering. On the Claude API, thinking counts against the context window. Which thinking blocks from earlier turns remain in the context depends on the Claude model, so she has to check the rule for each model she uses, such as `claude-opus-5-6` or `claude-sonnet-4-6`. A block that remains counts as input at its full length, not its summary's length.

She has two options. Thinking block clearing removes earlier blocks, but Claude loses that reasoning and the cache misses from the first cleared block. Prompt caching bills earlier turns, thinking included, at the cache read rate; unchanged thinking settings keep the cache matching.